`client_tool_results` and `server_tool_results`, both under `tools.agent_toolset_20260401.configs.web_fetch.url_sources` in the Anthropic Terraform provider's `anthropic_beta_bedrock_agent` data source, describe which tools' results contribute URLs that web_fetch may fetch. The two share one shape: four read-only nested attributes named `all`, `except`, `none` and `only`. No fields are documented inside `all` or `none`. The data source represents a Managed Agents agent on Amazon Bedrock.